**My handler only reads `delta.text`. Where did the reasoning go?**

*Q: I've streamed plain Claude responses in Python for ages and always read `delta.text`. After adding `"display": "summarized"` to `thinking`, I figured the summary would come through that same field.*

It comes through a different field. With a streamed thinking summary on the Claude API, `content_block_delta` events carry two kinds of delta, and you branch on `delta.type`. A `thinking_delta` holds a piece of the summary in `delta.thinking`. A `text_delta` holds a piece of the answer in `delta.text`.

```python
if event.type == "content_block_delta":
    delta = event.delta
    match delta.type:
        case "thinking_delta":
            print(delta.thinking, end="", flush=True)
        case "text_delta":
            print(delta.text, end="", flush=True)
```

Code that reads only `delta.text` shows the answer and never the summary.